**Release notes seem like an odd place to look, but a friend swears the claude.ai instructions for Claude Fable 5 are in there. True?**

Your friend is right. The Claude Platform release notes include a system prompts overview, and the entry for Claude Fable 5 is at https://platform.claude.com/docs/en/release-notes/system-prompts/overview#claude-fable-5. Keep the `#claude-fable-5` anchor in the link so that it points at this model's entry.

What you'll read there is the system prompt that Claude Fable 5 uses on claude.ai and in the Claude apps. If what you actually need is advice on writing your own prompts for Claude Fable 5, the "Prompting Claude Fable 5" guide offers model-specific guidance for long-horizon and agentic work.